The MCP Infrastructure Working Group maintains shared infrastructure for the Model Context Protocol project, and one success criterion sets a standard for the resources it manages. Such resources have a named owner, recorded configuration, and instructions that cover maintenance, recovery and removal. The criterion applies to resources managed by the Infrastructure Working Group, while other groups keep responsibility for their own work and services.